**With `order_by=time`, hourly buckets and grouping by model on Claude's usage analytics endpoint, how are several models within the same hour arranged?**

There are two levels of ordering. Once `order_by=time` and `time_bucket_width` are both set, the Usage and Cost Analytics API (beta) returns all rows for one time bucket before moving to the next. The most recent bucket leads by default, and `order=asc` starts from the oldest bucket instead. Inside a single bucket, the largest rows come first, so the biggest model row for an hour is the first one listed for that hour.

This query string walks forward through the hours:

```text
time_bucket_width=1h&order_by=time&order=asc&group_by[]=model
```

Expect no rows for an hour that had no usage.